Getting a case from the Claude for Government admin portal's Ask Claude panel to Anthropic support takes a manual step, because the panel writes the case but never submits it. Claude produces the text after the administrator clicks **Draft a support case**, when that option shows below an answer. Delivery comes next: the administrator uses **Copy and open Support**, then pastes the draft into Anthropic's support chat, which lies outside the FedRAMP High boundary of Claude for Government.